Volunteers at a food bank chat with a stock assistant that calls tools to count pallets and flag expiring cans. After each exchange, the app makes Claude write a "notes to self" paragraph and pastes it into the next prompt so that follow-up questions don't start from zero.

An agent on the Claude API that combines thinking with tool calls can keep its reasoning from one turn to the next, and a small inventory agent is Anthropic's own example of the pattern. The reasoning arrives in thinking blocks, which the app sends back with the conversation.

Three conditions matter. Which earlier blocks stay in the context depends on the model. A block that stays is billed as input at the length of the full thinking, not of its summary. Thinking block clearing removes earlier blocks to cut spend, but Claude then loses that reasoning.